A technology reporter named Tobias is writing a short item on Anthropic's model release. He has heard that two models came out together, and he needs to tell readers accurately who each one is meant for.

The two are Claude Fable 5.1 and Claude Mythos 5.1. According to Anthropic's changelog, Claude Mythos 5.1 shipped alongside Claude Fable 5.1 and is for Project Glasswing participants. Fable 5.1 is the successor to Claude Fable 5 and is on the Claude API, Amazon Bedrock, Google Cloud, and Microsoft Foundry.

Tobias should therefore attach the Project Glasswing condition whenever he mentions Mythos 5.1. He can also report what the pair share: a 1M token context window by default, 128K max output tokens, always-on adaptive thinking, and a price of $10 / $50 per million tokens.